**What exactly is a "driver" here?**

*Newbie question. People keep mentioning a driver when they talk about Claude browser agents, and I only know the word from printers and graphics cards.*

In the browser and computer toolsets (beta classes in Anthropic's Python and TypeScript SDKs), the driver is the piece that actually operates the browser or the desktop. The SDK connects Claude to that environment, but you, the developer, supply the driver. There are two ways to get one. A provider can give you a ready-made driver, and with it an agent takes a few lines of code. You can also write your own with a browser automation library such as Playwright, which is the advanced route for when no provider's driver fits.